**Commit message: drop forced `tool_choice` for Claude Opus 5.6 (Python SDK)**

```text
weather: stop forcing get_weather, switch model to claude-opus-5-6
```

Claude Opus 5.6 refuses the `tool_choice` types `tool` and `any` with a 400 error:

```text
tool_choice: type "tool" and "any" are not supported for this model.
```

The token counting endpoint rejects the same two types, so the pre-flight count needed the change too. Any forcing code inherited from Claude Opus 5, 4.8, 4.7, 4.6, 4.5, 4.1, or Claude Sonnet 5 is affected.

Removed from the Claude Opus 5 call:

```python
tool_choice={"type": "tool", "name": "get_weather"},
```

New call:

```python
client.messages.create(
    model="claude-opus-5-6",
    max_tokens=1024,
    tools=[{**tool, "strict": True} for tool in tools],
    tool_choice={"type": "auto"},
    messages=[
        {
            "role": "user",
            "content": "What is the weather in Paris? Use the get_weather tool.",
        }
    ],
)
```

Notes for whoever extends this module:

- The comprehension marks the whole `tools` list strict. That is acceptable today because `get_weather` is the only entry, it is a custom tool, and its `input_schema` was checked against the JSON Schema limitations. Once more tools arrive, apply `strict` selectively, to custom tools that fit.
- One of those limitations: each object in the schema sets `additionalProperties: false`. Nonstandard schema keywords were removed in this commit.
- Strict tools still need a path for output that fails the schema; the caller now has one.
- With `auto`, Claude Opus 5.6 may answer without calling the tool, so a response lacking a `tool_use` block is handled as a normal case.